Exactly one @ sign, with at least one character on each side and no whitespace anywhere, is what makes a Zoom JID (an identifier written like an address) acceptable in the partner-built Zoom plugin's chatbot example. The rule is expressed as a regular expression, applied only after the value is confirmed to be a non-empty string:

```javascript
/^[^@\s]+@[^@\s]+$/.test(jid)
```

A value like `v1abc123xyz@xmpp.zoom.us` passes. The check is the `isValidJID` helper, exported from `utils/validation.js` in this Claude plugin's example in anthropics/knowledge-work-plugins.